**Does the reviewer look at whether the preparer was allowed to book that amount? Asking about the checklist in Anthropic's finance plugin.**

Yes. One item on the review checklist in the plugin's journal-entry-prep skill is that the entry amount is within the preparer's authority level. Three other checks are worth knowing alongside it. The reviewer verifies that auto-reversal is set appropriately, with the note that accruals should reverse. The reviewer also confirms that the entry is not a duplicate of an existing one, and that any unusual or large amounts are explained and justified. All four are to be verified before the journal entry is approved.